To use Claude Platform on AWS from Java, add its artifact beside the base dependency of the Anthropic Java SDK:

```kotlin
implementation("com.anthropic:anthropic-java:3.27.0")
implementation("com.anthropic:anthropic-java-aws:3.27.0")
```

An application that relies on the AWS default region/credential chain and has `ANTHROPIC_AWS_WORKSPACE_ID` set can have both read by `AwsBackend.fromEnv()`. A builder, `AwsBackend.builder()`, exists as well. Support is in beta. Amazon Bedrock is a separate integration with its own artifact, `anthropic-java-bedrock`, so the class for Claude Platform on AWS is `AwsBackend`.